You can't edit the DNS records of a domain that belongs to your authentication vendor, and you don't have to in order to publish. A redirect URI hosted there is acceptable when an OAuth app first goes for review. The single proof that publishing a Sign in with Claude app (beta) calls for is the homepage's domain, which must be your own and not a hosting service's shared domain.